Two engineers at a podcast network disagree about why their traces stopped. One thinks somebody on the team turned the export off, and the other blames the endpoint.

The Anthropic Terraform provider (public beta) can settle it. Its `anthropic_beta_telemetry_destination` data source reads an OpenTelemetry destination, and the read-only `state.disabled.reason` tells whether a caller or the API disabled the destination and, when the API did, why. It has four nested attributes: `caller`, `invalid_address`, `redirect` and `sustained_failure`.

```hcl
data "anthropic_beta_telemetry_destination" "shows" {
  destination_id = "tdst_..."
}

output "state" {
  value = data.anthropic_beta_telemetry_destination.shows.state
}
```

In the output, they look under `disabled` and then `reason`. The `caller` attribute corresponds to a caller having disabled it, and the other three name the reasons for which the API did.